Testing on real hardware and iterating in the Simulator call for different credentials in the beta Claude for Foundation Models Swift package. Apple's App Attest needs a physical device, which rules out the Simulator and any machine without a Secure Enclave. Simulator sessions therefore use `.apiKey`, a development-only mode. On a device, supply the `clid_...` client ID from your Claude Console app integration to `.appAttest(clientID:)`.

```swift
// Simulator
ClaudeLanguageModel(name: .sonnet5, auth: .apiKey("YOUR_API_KEY"))

// Physical device
ClaudeLanguageModel(name: .sonnet5, auth: .appAttest(clientID: "clid_..."))
```